**`initial_events` on CreateSession (Claude Managed Agents)**

`initial_events` is an optional array in the CreateSession request of Claude Managed Agents (beta, header `managed-agents-2026-04-01`). It sends events at creation time and starts the agent loop in the same call. The array holds at most 50 events, and their validation is all-or-nothing.

```json
{
  "agent": "agent_abc123",
  "environment_id": "env_abc123",
  "initial_events": [
    { "type": "user.message", "content": [{ "type": "text", "text": "Review the auth module." }] }
  ]
}
```